Plugin Management is a plugin in the Claude marketplace, listed at claude.com/marketplace/plugins/cowork-plugin-management. Its listing describes it as a way to create, customize and manage plugins tailored to an organization's tools and workflows. The plugin therefore works on other plugins, building new ones and adjusting them to suit a particular organization.